How long a custom tool runs decides how to answer its calls on the Claude Messages API. If the tool finishes within seconds, return an ordinary result: deferring it usually adds another request and a response, and the ordinary route is simpler. If the tool needs minutes, as builds, test runs and jobs on other systems do, the application can respond immediately and supply the outcome when the work ends. That second approach is the async tools feature, supported on select models including Claude Haiku 5.5.